**From a production error to a proposed fix**

Getting from a fresh Sentry error to a reviewable code change takes several steps: reading the stack trace, finding the cause, proving the bug, and writing the fix. One example app hands those steps to a Claude Managed Agents session. Through the Sentry MCP server the agent pulls the trace and Seer's root cause analysis, writes a failing test in a cloned copy of the repository to reproduce the error, repairs the code, and ends with a pull request. That app is the sentry-autofix quickstart, found under `managed-agents/sentry-autofix` in anthropics/claude-quickstarts.